An organization's usage credits pay for the tokens that PR Steward uses while it fixes the team's GitHub pull requests. Until someone sets a spend limit for the agent, it runs without a limit of its own, and the person who sets it must hold an Owner role. PR Steward is available as a public beta to Claude organizations on a Team or Enterprise plan.